The board-minutes skill in Anthropic's corporate-legal plugin (claude-for-legal repository) provides a five-part brief for a non-lawyer whose draft minutes have not been reviewed by an attorney. It covers what was decided (resolutions, votes, who was present), what the draft captures and what remains a placeholder, and open attendance, quorum or conflict questions. It lists what could go wrong: misstated resolutions, missing disclosures, quorum defects and privilege leakage in discussion summaries. It also suggests asking whether the discussion depth is right, whether exec-session notes are properly segregated, and whether any items need more documentation.